A science librarian is helping a neuroscience group gather background reading, and the group wants published papers, unpublished manuscripts and shared datasets. She needs to know whether their assistant covers all of that.

In the bio-research plugin from Anthropic's anthropics/knowledge-work-plugins repository, the `start` skill sorts MCP servers (the plugin's data sources and tools) into groups. The group called "Literature & Data Sources" has four entries:

- `~~literature database` for biomedical literature search
- `~~literature database` for preprint access in biology and medicine
- `~~journal access` for academic publications
- `~~data repository` for collaborative research data (Sage Bionetworks)

Names beginning with `~~` are placeholders for tools. All of the group's needs appear in that list, and because `start` tells Claude to report which servers are connected and which are not yet set up, she can see which of the four are ready.